A product marketer, Saoirse, kept hearing from the sales team that two rivals had smoother sign-up experiences. She needed a written comparison for Monday's planning meeting, with some view of what it meant for strategy.

In Anthropic's Product Management plugin, `/competitive-brief` researches competitors and creates a brief containing feature comparisons, positioning analysis and strategic implications. The plugin's `competitive-analysis` skill covers feature comparison matrices, positioning analysis and win/loss analysis.

The plugin's example workflow is close to Saoirse's request:

```
You: /competitive-brief
Claude: Which competitor(s) or feature area do you want to analyze?
You: Compare our onboarding flow to [competitor A] and [competitor B]
```

In that illustration, Claude researches the competitors' onboarding approaches and then generates a brief with a feature comparison, strengths and weaknesses, and strategic implications. Saoirse would put her two rivals' names in place of the brackets.